**Command to launch Claude Code with my homemade channel server?**

For a local channel server named `webhook`, start the session with the development flag:

```bash
claude --dangerously-load-development-channels server:webhook
```

Claude Code then spawns `webhook.ts` for you. A channel is an MCP server on the same machine that pushes events into the session, and Claude Code runs it as a subprocess and talks to it over stdio. The project setup and the server's `.mcp.json` entry have to be in place first. Channels are in research preview, and Team and Enterprise organizations must explicitly enable them.